A developer who is used to tuning newer Claude models through the effort parameter will find no such control on the legacy Haiku model. Effort is not supported there, and the model does not use adaptive thinking either. Thinking on Claude Haiku 4.5 is configured by hand, with the type set to `"enabled"` and a budget given in `budget_tokens`:

```
thinking.type: "enabled"
```

The name of this manual mode is extended thinking.